# Test plan: speeding up a report-writing agent on the Claude API

**Workload.** An agent built on the Claude API gathers data over several calls and writes a long report. Nobody watches it work; users notice only when the report is complete.

**Which wait matters.** The whole task, not the first token. For such a wait, writing output usually takes most of the time. Shortening the prompt would be a latency lever if users were waiting for the first token, but here it is expected mostly to save cost.

**Order of tests.** No requirement fixes an order, so the plan uses the default one, which sorts levers into three kinds by what they risk.

1. *Request and display settings.* Caching, streaming and thinking display go first.
2. *Loop and output changes.* Input tokens, the agent loop and output tokens go second. Given where the time goes, output tokens deserve close attention. These changes alter what the model sees or what it writes, so a faster run counts only if report quality holds.
3. *Tradeoffs.* Fast mode, effort, model choice, thinking off and limits on the longest task go last. Each exchanges dollars, capability or answers for seconds, and the results table records what was given up beside the time gained.

**Acceptance rule.** Every candidate, from any of the three kinds, runs against the eval, the team's fixed set of report requests with quality scoring. No stage is exempt.

**Recording.** Each row lists the lever, its kind, whole-task time before and after, and the eval outcome.